# Briefing: When the RTMS Webhook Does Not Arrive

**The constraint.** The RTMS bot example in the partner-built Zoom plugin for Claude labels one point critical: Zoom's Real-Time Media Streams (RTMS) require a webhook. A bot cannot poll in its place. When `meeting.rtms_started` never comes, RTMS is unavailable and the correct response is to abort.

**The mechanism.** The function `waitForRTMSWebhook(meetingUuid)` returns a Promise and starts a timer. If the timer reaches `webhook_wait_timeout_ms` before the event is received, the Promise rejects, and the calling code logs the abort:

```javascript
try {
    console.log('[RTMS] Waiting for webhook...');
    const rtmsInfo = await waitForRTMSWebhook(MEETING_UUID);
    console.log('[RTMS] Webhook received, connecting...');
    await connectToRTMS(rtmsInfo);
} catch (error) {
    console.error('[RTMS] ABORT:', error.message);
}
```

**What to check.** The rejection error lists three possible causes:

1. The meeting hasn't started.
2. RTMS is not enabled for this meeting.
3. The webhook endpoint is unreachable.

**How long to wait.** The default for `webhook_wait_timeout_ms` is 300000, or 5 minutes. The example advises a longer wait when meetings may start late, which corresponds to the first cause, and a shorter one when fast failure detection is needed.

**A short wait in practice.** The example's fail-fast profile for development and testing cuts the wait to 1 minute and keeps retries low:

```bash
export RTMS_CONNECTION_MAX_ATTEMPTS=2
export RTMS_CONNECTION_RETRY_DELAY_MS=2000      # 2s
export RTMS_RECONNECT_MAX_ATTEMPTS=1
export RTMS_RECONNECT_BASE_DELAY_MS=1000        # 1s
export RTMS_WEBHOOK_WAIT_TIMEOUT_MS=60000       # 1min
```